**Briefing: Anthropic's "Complete Guide to Building Skills for Claude"**

**Subject.** The guide is about skills, which are instruction folders that teach Claude specific tasks or workflows. Anthropic presents them as among the most powerful ways to customize Claude. The stated benefit is that preferences, processes and domain expertise no longer need explaining in every conversation, because the user teaches Claude one time and gains from it on each later use.

**Audience.** Three kinds of reader are named. Teams are included when they want to standardize how Claude works across their organization. Developers are included when they want Claude to follow specific workflows consistently. Power users who want Claude to follow specific workflows make up the third group.

**Scope.** The guide runs from planning and structure through testing and distribution, and it applies whether a skill is meant for its builder, a team or the community. It lists four things that readers will learn:

1. Technical requirements and best practices for skill structure.
2. Patterns for standalone skills and MCP-enhanced workflows.
3. Patterns that Anthropic has seen work well across different use cases.
4. How to test, iterate on and distribute skills.

**Stated outcome.** According to the guide, a reader who reaches the end will be able to build a functional skill in a single sitting. Its estimate for building and testing a first working skill with the skill-creator is about 15-30 minutes.